**Wording a request for a status update**

"The user hasn't heard from you in a while: say in a few words what you're doing, then continue." Anthropic's example uses that single sentence to ask a silent Claude agent for a progress update. It requests only a few words and ends by telling Claude to keep working. After several tool-calling steps that show the user nothing, the Python loop sends it in a `system` message with `"clear_at": "next_user_message"`, a beta feature enabled by `mid-conversation-system-clear-at-2026-08-21`. The code stores the sentence in a constant named `REMINDER`.